An event-catering planner wants to show customers what its lead agent asked each helper to do, such as "price a vegetarian menu for 80." So far the developer has had the lead agent restate every handoff in its visible text and has scraped those lines with a regular expression.

Claude Managed Agents (beta) already records the handoffs. In a multiagent session, a coordinator agent delegates to other agents, each in its own thread. The `agent.thread_message_sent` event means that the thread whose stream carries it sent a message to another thread. It includes `to_session_thread_id`, `to_agent_name` and `content`.

On the session-level stream, which is the primary thread, the event means the coordinator sent a task or a follow-up to an agent. The planner can display `content` under `to_agent_name`. On a child thread's own stream the sender is that child, so the coordinator reading holds only on the primary stream.